How long to wait after a rate-limited Claude API call does not have to be guessed, since the response can state the number of seconds in its `retry-after` header. Python code reaches that header through the caught `anthropic.RateLimitError`, at `e.response.headers`. Supplying a default to `.get()` covers a response without the header, and 60 seconds serves as that fallback in this line from the `except` block:

```python
retry_after = int(e.response.headers.get("retry-after", "60"))
```